**The Projects notification setting in the Claude mobile app**

**Projects** is a setting under **Settings > Notifications** in the Claude mobile app. With it turned on, your phone is notified when a thread in one of your Claude Code projects asks you a question. A project is an ongoing conversation in which Claude coordinates related work, and each thread is a session it starts for one task. Projects are in public beta on Pro, Max, Ultra, Team, and Enterprise plans. The phone might not be notified while you're using the project on your computer.